**Why the expensive turns line up with user input**

Some thinking-enabled agents on the Claude API write heavily to the prompt cache only at particular moments: right after a run of tool use ends and a person sends a normal message. Check the model first. A Haiku through 4.5, a Sonnet older than 4.6 or an Opus older than 4.5 removes already cached thinking blocks from context on that kind of request, and the history after the first removed block stops being cached. This is thinking-block stripping, and the metric that reveals it is a spike in `cache_creation_input_tokens`.